Marisol, a blind backend developer, opened a coding assistant in her terminal and heard VoiceOver recite strings of line-drawing symbols, then start over every time a loading animation ticked. She could barely find the actual answer under the noise.

Claude Code has a screen reader mode that replaces its visual terminal interface with flat, linear text for screen readers such as VoiceOver and NVDA. In this mode Claude Code draws no box-drawing characters for the interface chrome, gives no cues through color alone, and doesn't redraw content that hasn't changed. Progress spinners become static text.

The mode is opt-in and doesn't turn on automatically when a screen reader is running. Marisol can try it for one session:

```bash
claude --ax-screen-reader
```

To keep it for every session on her machine, she adds `"axScreenReader": true` to her user settings file.